Data exports are the means by which the Primary Owner of a Claude for Work organization (Team or Enterprise plan) can request access to a member's user data. The Primary Owner is the person the organization designates to manage members' Work accounts and associated data. An export may contain the member's conversations with Claude, the files the member uploaded, and usage patterns.